**What does Boris Cherny mean when he calls Claude Tag a "vertical slice"? An example would help.**

He contrasts it with loops and routines, which take one repeated task horizontally off many engineers; the vertical slice carries a single piece of work through its stages. On the Ramp episode of Office Hours, Boris Cherny of Anthropic gave the example of having Claude Tag ship an experiment. Tag makes the experiment and lands the PR, then uses a routine to check in the next day and confirm that exposures are balanced. It increases exposure, makes sure the experiment is running, and maybe a couple of weeks later puts up another PR to ship a variant. Cherny said his part was the initial request and stamping the pull request; Claude did the rest.